**Q: How much of a team's time should go to roadmap features versus cleanup and surprise requests? I'm curious what the roadmap-update skill considers normal.**

The roadmap-update skill in Anthropic's Product Management plugin describes a healthy capacity allocation for most product teams as a 70/20/10 split:

- **70% planned features**, meaning roadmap items that advance strategic goals.
- **20% technical health**, which covers tech debt, reliability, performance and developer experience.
- **10% unplanned**, a buffer for urgent issues, quick wins and requests from other teams.

The numbers are not fixed for every team. The skill says to adjust the ratios based on team context, such as whether the product is new or mature.